**`predecessor_reordered`, `predecessor_missing` and the contiguous-window rule**

`predecessor_reordered` and `predecessor_missing` are the two kinds reported by the chain check of preserved thinking on the Claude API. Each `thinking` block's `signature` records the previous thinking block, so the order of replayed blocks matters. The kinds appear when blocks were re-ordered, or one was taken out of the middle, while the rest of the prefix (the conversation before the block) stayed intact. An application that replays only some thinking blocks must send a contiguous window of the original sequence, dropping from the front or the back.